**Loading embeddings and their text into the vector store**

Once every text chunk has an embedding (a numerical vector capturing its meaning), the pairs need to go into a vector database for later search. The third step of the retrieval-augmented generation (RAG) flow in Claude Academy's course "Claude with Google Cloud's Vertex AI" creates an empty store, lines up embeddings and chunks with Python's `zip`, and saves each vector together with its original text. The store is the course's custom `VectorIndex` class, and the saving method is `add_vector`:

```python
store = VectorIndex()

for embedding, chunk in zip(embeddings, chunks):
    store.add_vector(embedding, {"content": chunk})
```